**CA fingerprint check after setup reissues an MCP tunnel certificate**

The certificate authority (CA) fingerprint identifies an install's CA on a Claude Enterprise MCP tunnel's page. When you correct a domain or ID on an install whose server certificate setup issues, an Owner looks for that fingerprint under **Certificates** on the correct tunnel. A revoked entry means you replace the setup-created CA right then. Record the old fingerprint too, because you need it to compare CA fingerprints and to revoke credentials on the wrong tunnel. Research preview tunnels follow this procedure only on release 3.0.0 or later.